QA testers for a furniture assembly help desk reuse one long-lived conversation for every test. After a developer disabled background batch jobs on the agent, the testers reported that their conversation could still start them. Nothing is broken. In Claude Managed Agents (beta, header `managed-agents-2026-04-01`), the `workflows` setting controls dynamic workflows, programs that run many agents in the background, and a session copies that setting when it is created. Editing the agent later leaves existing sessions unchanged, whether the edit enables or disables the feature. To test the new configuration, create a fresh session after the update, as in Python:

```python
session = client.beta.sessions.create(
    agent=agent.id,
    environment_id=environment.id,
)
```

The setting belongs to the `multiagent_20261001` type, which is not offered on Amazon Bedrock.